A discovered repository skill is presented to a Claude Managed Agents (beta) agent through its name, its description and its path in the sandbox. "Discovered" means found in the root `.claude/skills` directory of a GitHub repository that was mounted with `github_repository` when the cloud sandbox session started. The agent sees those three details for every such skill. Once a task matches one of them, it reads that skill's `SKILL.md`, along with any scripts or resources that the skill ships.